A codebase built with React, Vue or Next.js leads the claude-code-setup plugin's claude-automation-recommender skill to Playwright MCP, its pick for frontend browser automation. Popular npm packages lead instead to context7, the MCP (Model Context Protocol) server for current library documentation. One package gets its own row in the skill's quick-reference table: finding `@anthropic-ai/sdk` results in the suggestion "context7 for Anthropic docs".